Every Friday a paralegal in a small in-house team visits regulator websites, copies new items into a spreadsheet, and writes a summary email for Monday. Comment deadlines live in a separate calendar that nobody trusts.

The Regulatory Legal plugin for Claude Cowork covers this routine. It watches regulatory feeds, compares new rules with the team's policy library, keeps track of comment deadlines and open gaps, and writes the digest that the team reads on Monday morning. It is one of twelve practice-area plugins for legal teams. Once it is added, its regulatory-change skills are available, including `/policy-diff`, `/reg-feed-watcher` and `/cold-start-interview`. Where an admin manages plugins, it may not be available yet. In that case a plain prompt in Cowork can still draft a compliance brief.